**Q: How does Portfolio mode of `modernize-assess` fan out across systems?**

In Anthropic's code-modernization plugin for Claude Code, it depends on whether the Workflow tool is available. If so, the command tells Claude to list the subdirectories first, because the workflow script has no filesystem access, and to tell you the count: 30 systems means 30 agents. Claude then runs one survey agent per system:

```
Workflow({
  name: "code-modernization:modernize-portfolio-assess",
  args: { parentDir: "<parent-dir>", systems: ["<sub1>", "<sub2>", ...] }
})
```

The plugin registers that name. If the tool does not know it, Claude passes `scriptPath: "${CLAUDE_PLUGIN_ROOT}/workflows/portfolio-assess.js"` instead. Without the Workflow tool, Claude gathers the same row of metrics for each system itself.